# The life of a public name in the Anthropic Python SDK

This timeline follows a helper and its parameters through the rules in `CLAUDE.md`, the contributor guide of anthropics/anthropic-sdk-python.

**Before it ships.** The author confirms that no existing public function or parameter already does the job, because the SDK keeps one way to do each thing. If the caller already holds the needed data as an object, the parameter is that object, since an id alone would force a second fetch. Parameter names are settled now, as keyword names are part of the public contract.

**At export.** The package's `__init__.py` imports the name explicitly, either as `from ._client import Foo as Foo` or through `__all__`. Both forms are in use, and star imports are not added, so reviewers can see the public surface. Types in its signature are re-exported, and internal helpers stay out of the public package.

**If it is renamed.** Users import symbols by name, so the old name remains as an alias. In `types/web_search_tool_20250305_param.py`:

```python
UserLocation = UserLocationParam
```

**When a parameter is retired before a major version.** It stays in the signature and keeps working. Passing it emits a `DeprecationWarning` whose `stacklevel` points at the caller's line, and a `@deprecated` overload lets type checkers flag the call.

**At the next major.** The parameter is removed and `MIGRATION.md` records the removal.

**The exception.** An error replaces the warning only when the old behaviour can't be honoured at all. `reject_unrestricted_paths` in `lib/tools/_deprecations.py` raises `TypeError`, because neither behaviour the flag once chose between still exists, and its message says what to pass instead.